Docfarm, a Claude marketplace plugin for hosting and tracking documents, claims in its listing that "Over time, your docs learn from what works." According to that listing, the system identifies winning content, benchmarks it across the organization, and then suggests smarter, higher-performing versions of the templates that the user already has.